**Q: My agent does big refactors. I don't care about history, I just want a panic button that puts the files back if a run goes sideways. What's the simplest design in the Claude Agent SDK?**

Use the "checkpoint before risky operations" pattern. Enable file checkpointing and the `replay-user-messages` extra argument, which puts checkpoint UUIDs in the response stream. Hold a single variable and overwrite it with the user message UUID of each prompt that starts a turn, so it always contains the latest checkpoint. When something goes wrong during processing, call `rewind_files()` (Python) or `rewindFiles()` (TypeScript) with that UUID straight away and break out of the loop.

Mind the coverage: a change made by a Bash command such as `sed -i` isn't undone unless a tool such as Write or Edit had modified that file in the main conversation, and subagent edits aren't tracked.